**Is there a dedicated git tool in Claude Managed Agents? I can't work out how the agent is supposed to commit to a mounted GitHub repo.**

The agent runs `git` through the `bash` tool. When a session has a `github_repository` resource (the entry in `resources` that clones a GitHub repo into the session container), the agent can read the files, edit them, commit, and push, with the git commands issued in `bash`.

That resource gives filesystem access and git access, and nothing more. A pushed branch is within reach, but generating a pull request is not: for that, the agent also needs access to the GitHub MCP server. Pushing further depends on the resource's token, which needs `Contents: Read and write` if it is a fine-grained PAT.